**Q: Does ZDR cover Managed Agents? And how long do session transcripts stick around?**

Zero data retention (ZDR) doesn't cover Claude Managed Agents: the feature is not eligible. The one exception is self-hosted Managed Agents under Legacy ZDR.

As for lifetime, a session is a stateful resource, and its transcript persists until you delete it. A session that finishes its work moves to the `idle` status and can still be retrieved, so completion doesn't clear anything. When you want a transcript gone, deletion is the action to take. Delete is one of the session operations, alongside retrieve, list, update and archive, all in beta under the `managed-agents-2026-04-01` header.